The Meeting Prep Agent managed-agent template in Anthropic's anthropics/financial-services repository regards client-provided documents and inbound emails as untrusted. It uses a three-tier split, dividing the work among `profiler`, `news-reader` and `pack-writer`. Of those three, `news-reader` alone touches untrusted documents; `profiler` and `pack-writer` do not touch them.